**Q: Stream first or message first when starting a turn in a Managed Agents session?**

Stream first. With the Python SDK for Claude Managed Agents (beta, header `managed-agents-2026-04-01`), open `client.beta.sessions.events.stream(session_id)` as a context manager in a `with` statement. Send the `user.message` event afterward, from inside that block, and then loop over the events:

```python
with client.beta.sessions.events.stream(session_id) as stream:
    client.beta.sessions.events.send(
        session_id,
        events=[
            {
                "type": "user.message",
                "content": [{"type": "text", "text": "Deploy main to staging."}],
            },
        ],
    )
    for event in stream:
        print(event.type)
```

The `session_id` value is the session's ID, which starts with `sesn_`. A real client replaces the `print` with handling for each event type, such as starting a tool on `agent.custom_tool_use`.